**Q: I'd like to test how Claude Code sounds with my screen reader before I commit to anything. Can I try its screen reader mode just once without editing config files?**

Yes. Start Claude Code with the `--ax-screen-reader` flag:

```
claude --ax-screen-reader
```

The flag turns on screen reader mode, Claude Code's plain and sequential text output, for that one session only, and no settings file is involved. It requires Claude Code version 2.1.181 or later. The session's first line confirms that the mode is active, and in v2.1.206 and later it reads `[Screen Reader Mode: on via flag]`. If you like the result, adding `"axScreenReader": true` to `~/.claude/settings.json` keeps the mode on permanently.